List Session Thread Events is an endpoint in the beta sessions part of the Claude API. It is called with the HTTP method GET, and its job is to list the events that belong to one thread of a session. The path carries two parameters, `session_id` for the session and `thread_id` for the thread within it:

```
GET /v1/sessions/{session_id}/threads/{thread_id}/events
```

The final path segment is `events`, which follows the thread ID.